# Upgrade order for the advisor tool: advisor first, executor first, or both

The advisor tool, which is in beta, pairs two models: the executor that handles the request and the advisor named in the tool definition's `model`. The advisor must be at least as capable as the executor. That rule determines which upgrade orders to Claude Fable 5.2 work.

**Executor first fails.** A Claude Fable 5.2 or Claude Mythos 5.2 executor accepts only Claude Fable 5.2 or Claude Mythos 5.2 as advisor. Leaving Claude Fable 5.1 or Claude Mythos 5.1 in that role returns a 400 `invalid_request_error`.

**Advisor first works.** Every executor model accepts `claude-fable-5-2` as its advisor, so the current executor can stay. Before shipping, check any code that reads the advice text, because a Claude Fable 5.2 advisor returns its advice encrypted.

**Both together works in new conversations.** Change the executor's model ID and set the advisor's `model` to `claude-fable-5-2` or `claude-mythos-5-2`. The advisor's `model` is part of `tools`, and Claude Fable 5.2 runs a prefix check that detects mid-conversation edits to `tools`. Sending earlier thinking blocks back after the change returns a 400 error, unless `prefix_mismatch_behavior` is `"drop_block"`.

Going advisor first doesn't make mid-conversation edits safe. A Claude Fable 5.1 or Claude Opus 5.5 conversation may continue on Claude Fable 5.2, but one whose `system`, `tools` or earlier messages were changed can get the 400 "bound to a different conversation" error there.

An agent in Claude Managed Agents that has an advisor follows the same model requirements. When its model changes to Claude Fable 5.2, set that advisor's `model` to `claude-fable-5-2` or `claude-mythos-5-2`.